# Decision Guide: Should an MCP Server Return a Task?

A server that supports the MCP Tasks extension (`io.modelcontextprotocol/tasks`) can answer a supported request with a standard result or with a `CreateTaskResult`, which gives the client a task to poll. This guide follows SEP-2663 (created 2026-04-27, Final). It is preserved as a historical record, and the current MCP specification takes precedence.

**Is the work a good fit?** Expensive computations and batch processing requests are the typical candidates, and so is work that wraps an external job API, onto which tasks map naturally.

**Did this request include the Tasks capability?**

- **Yes.** The server MAY return either `CreateTaskResult` or the standard result, such as `CallToolResult`. The decision belongs to the server alone and is made per request. The capability is not a demand for a task, and clients send no task preference.
- **No, and the work can be serviced without a task.** Return the standard result. Sending `CreateTaskResult` is forbidden (MUST NOT), even if the same client declared the extension previously.
- **No, and a task is unavoidable.** The server MUST return error `-32021` (Missing Required Client Capability) and indicate the required extension. The message wording is non-normative.

```jsonc
"data": {
  "requiredCapabilities": {
    "extensions": { "io.modelcontextprotocol/tasks": {} }
  }
}
```

**How is the response labeled?** The `resultType` field, which SEP-2322 introduced, distinguishes the shapes. Its type is `"complete" | "input_required" | "task" | string`, and `"task"` comes from this extension. A `CreateTaskResult` MUST carry `"task"`, and no other result type may use that value.